However large an accepted photo is, its token cost on Claude has a ceiling, because anything beyond the model's long-edge or visual-token limit (visual tokens are 28×28-pixel patches) gets scaled down to the biggest size the tier allows, proportions intact. Screenshots and zoom images handed back to the computer use and browser use toolsets never get this treatment; the API refuses them when they are too big. For any other image, an application that prefers the error to the shrinking sets the image block's `transformations` field.